**Where the agent loop and the data path each run**

Anthropic runs the agent loop, and the developer's notebook process runs every database query. That division is how the Claude Cookbook's fraud-review agent connects Claude Managed Agents to MongoDB Atlas through host-side custom tools. Since only the notebook talks to the cluster, two secrets remain with the developer and are never placed in the agent or its sandbox: the embedding key and the database connection string, `MONGO_URI`.